The tools, MCP servers and skills of an inline agent in Claude Managed Agents (beta) are a subset of the session agent's. An inline agent is one that a workflow (an agent-written program) defines for a run, and the session agent is the agent the session runs. The inline agent gets all of them, but the API doesn't guarantee this. Its tools keep their permission policies. When it uses its MCP servers, it does so with the credentials the session resolves for those servers.